The Feature Factory, Michael Carpenter's Claude Code development system at Twilio, gained its autonomy safeguards in sequence. Stall detection, which spots agents that are stalled, oscillating or idle, came first. Safety floors then replaced infinite budget defaults. Sandbox mode followed, providing isolation. After that came phase retry, which preserves partial progress when an agent hits its turn limit.